A greeting-card site produces verses with two models: Claude Opus 4.7 for custom orders and Claude Sonnet 4.6 for bulk templates, where the code raises `top_k` for variety. The product manager asks whether all of this text is marked as AI-generated in the same way.

Anthropic's text watermark is the relevant mechanism. The November 3, 2026 release notes announced that text generated by Claude Mythos 5, Claude Opus 4.7, and Claude Sonnet 4.6 carried it on supported platforms, which are listed in the help article "How Claude marks AI-generated content."

That announcement included one exception. On Claude Sonnet 4.6, text for a request that set `temperature`, `top_p`, or `top_k` to a non-default value might not carry the watermark. The bulk verses fall under the exception. To stay outside it, the developer leaves all three parameters at their defaults on Claude Sonnet 4.6.